**Two usage endpoints, two permissions?**

*Claude Models on Google Cloud (Anthropic managed) has a messages usage report and an analytics usage route. One permission each?*

One for both. The Google Cloud IAM permission `usageAnalytics.list` authorizes the pair:

```
GET /v1/organizations/usage_report/messages
GET /v1/organizations/analytics/usage
```

Whoever is authorized for the first route is authorized for the second. In terms of predefined roles, that means a holder of `roles/claude.admin`, since `roles/claude.user` and `roles/claude.viewer` don't include `usageAnalytics.list`. Without the permission, Google Cloud answers either request with HTTP 403. Some routes might not be available to your organization, so check feature support as well as the role.